`allowManagedPermissionRulesOnly` is a Claude Code managed setting used in the HIPAA settings example in anthropics/claude-code. It hides the always-allow choices in permission prompts and ignores the allow, ask and deny rules in developers' settings files. It also affects Cowork (local mode): in a task that asks before edits, Claude can't write to connected folders until the administrator adds allow rules for those folders.